The owner of a growing online homeware shop has added the Operations plugin to Claude and is now staring at an empty message box, unsure how to phrase a first request.

The Operations plugin's page in the Claude marketplace offers a sample prompt for each of four uses:

- Process documentation: "Document our end-to-end order fulfillment process with decision points and SLAs"
- Vendor management: "Compare proposals from three vendors and summarize trade-offs"
- Change management: "Draft a change management plan for our CRM migration"
- Capacity planning: "Analyze our current team utilization and forecast hiring needs for Q3"

Every sample is one plain sentence that names a task and its subject. Because her shop ships orders daily, the order fulfillment prompt fits her best, and she can use it as written. If she later collects bids from three packaging suppliers, the vendor prompt applies.